Membership files at a climbing gym are cleaned up by an agent that uses the shell both to list folders and, now and then, to do something drastic. A yes-or-no switch for the whole shell is too blunt for the gym's developer, who wants the decision made command by command.

The `auto` permission policy in Claude Managed Agents works at that level:

```json
{ "name": "bash", "permission_policy": { "type": "auto" } }
```

Placed in the `configs` of `agent_toolset_20260401`, this entry has the server assess every call from three things: the tool, the call's input and the session content so far. Two `bash` calls can therefore end differently. A call judged safe runs. A high-risk call is denied; the agent gets an error result, the session continues, and the client cannot override it. When the server reaches no determination, the session pauses until the client sends a `user.tool_confirmation`.